A lab manager plans to write down her group's procedures for an AI agent and has no sense of scale. Is this a one-page job or a large project?

It depends on the work. Anthropic illustrates the range of Agent Skills, folders that package instructions and scripts for agents, with three examples. The simple one is a "Status report writer" of ~100 lines, made of templates and formatting. The intermediate one is a "Financial model builder" of ~800 lines, which handles data retrieval and Excel modeling with Python. The complex one is an "RNA sequencing pipeline" of 2,500+ lines, which coordinates HISAT2, StringTie and DESeq2 analysis.

Her weekly progress update resembles the first example. An analysis that chains several bioinformatics tools together resembles the third.